Agents built with the Claude API, in which Claude plans its own use of a set of basic tools, have a lower successful task completion rate than workflows, which are predefined series of calls to Claude. Their behavior is also less predictable. These are downsides to weigh against the flexibility that an agent offers when choosing an architecture for an application.